**Q: What results did T-Mobile see in its app after giving engineers a Claude-based development platform?**

A: Anthropic's December 17, 2026 article reported gains in both delivery and review after T-Mobile rolled out NexCode, its in-house AI development platform in which engineers use Claude. The company doubled the speed at which it delivers new features in T-Life, the app customers use to manage their wireless service and access benefits. NexCode also helped T-Mobile double its app software release cadence. On quality, the article said 70% of critical issues were being caught at the first level of review, before customers saw them.